Late one evening, a data engineer named Chloe watched a Claude Code reply stop mid-sentence and sit silent. A few minutes later the request was cut off and tried again, though she had configured nothing of the kind.

She had seen the streaming idle watchdog. It aborts and retries when a response stream produces no events for 5 minutes. Claude Code 2.1.196 turned it on by default for all providers, so it applies whichever provider Chloe's team uses and needs no opt-in. The trigger is 5 minutes without any event on the stream.

If she wants it off, one environment variable disables it:

```bash
CLAUDE_ENABLE_STREAM_WATCHDOG=0
```

Leaving that variable unset on version 2.1.196 or later keeps the watchdog active, with silent streams aborted and retried after the 5 minutes pass.